**Tunnel ID checks out, domain doesn't. Claude Enterprise MCP tunnel. New connect token or setup token required?**

Neither. When the domain is the only wrong value, the credentials stage of the correction doesn't apply, and you move from editing straight to deploying.

Have an Owner confirm both values on the correct tunnel's page in claude.ai so you know the ID really matches. Then edit `tunnel.domain` on Helm, or `TUNNEL_DOMAIN` in the first host's `.env` on Docker Compose, and continue with the deployment steps for your kind of server certificate. With Argo CD, turn off automated sync, record `setup.skip` and set it to `false` before making the edit. A research preview tunnel needs release 3.0.0 or later to use these steps.